Before a planning meeting, engineering manager Ruth hears that the Model Context Protocol (MCP) tightened its rules on servers asking clients for things. She wonders whether her team's servers, which ask the model for summaries during tool calls, need a rewrite budgeted.

The change is SEP-2260, an MCP proposal created 2026-02-16 and now Final, which ties server requests to an originating client request. It expected minimal to no impact on existing implementations, for two reasons. First, sampling (a server requesting LLM assistance) and elicitation (a server gathering user input) remain fully supported within tool execution, resource reading and prompt handling. Second, research on GitHub found only one implementation of standalone server requests, and the proposal's author owned it. Since Ruth's servers sample during tool calls, they fall under the preserved patterns. The current MCP specification remains the authority on later requirements.